For a first local experiment with the Claude API in Python, the recommended client is one whose code contains no key at all. The Anthropic Python SDK can pick up credentials from the environment by itself, so hardcoding a key is unnecessary and discouraged. Run `pip install anthropic` to get the SDK, and then call the constructor with empty parentheses, which is `anthropic.Anthropic()`:

```python
import anthropic

client = anthropic.Anthropic()  # credentials come from the environment
```